After an encryption key outage, an administrator may have a backlog in the Claude Enterprise Plugins API: an archive to download, a version to promote, and a library-marketplace plugin whose delete returned `400 cmek_key_disabled`. One change ends the key-related failures for all three. It also makes the encrypted fields `release_notes`, `components`, `display_name`, `manifest_version`, and `description` readable again in place of `null`. That change is restoring the organization's customer-managed encryption key.